**Change request: attach a customer-managed encryption key to a Claude Platform workspace**

*Summary.* A customer-managed encryption key (CMEK) has been registered as an external key through the Admin API. This change validates it and attaches it to a workspace using the Python SDK.

*Inputs.* Two identifiers are required, and their prefixes tell them apart. The external key ID has the form `ekey_<id>` and is the `id` value in the create response, an object with `"type": "external_key"`. The workspace ID begins with `wrkspc_`. Both steps below use the `ekey_` value, while only the second uses the workspace ID.

*Target.* The workspace has to retain data. A new workspace is preferred, since anything a workspace already holds remains under Anthropic's key after the attachment.

*Step 1: validate.* This matches **Verify** in the Claude Console.

```python
client = anthropic.Anthropic()
validation = client.organization.external_keys.validate("ekey_<id>")
print(validation.status, validation.error)
```

The response type is `external_key_validation`. Proceed when `status` is `success` and `error` is null. A `status` of `failure` halts the change, and `error` carries the reason.

*Step 2: attach.* The attachment is made by updating the workspace, so the method lives under `workspaces` and not under `external_keys`.

```python
workspace = client.organization.workspaces.update(
    "<workspace-id>", external_key_id="ekey_<id>"
)
print(workspace.id, workspace.external_key_id)
```

*Acceptance check.* The returned workspace reports the attached key's ID in `external_key_id`. Confirm that it equals the `ekey_` value listed under inputs.

*Rollback plan.* None exists for step 2, because attaching a key can't be undone. The reviewer should compare both IDs against the intended ones before the step runs.

*Lasting risk.* Should the key be deleted later, Anthropic cannot recover the data it protects.